A Google Cloud Storage bucket that serves as customer-owned storage for Enterprise Frontier Safeguards (EFS, in beta) should be new and for one organization alone. An organization that already has a bucket can use that one. On Claude Models on Google Cloud (Anthropic managed), create and test the bucket before you turn on EFS. After a workspace uses it, the bucket is tied to the organization, a tie to treat as permanent, and you can't delete its storage destination. Ask your Anthropic account team before moving to another bucket.